**I assumed the La Growth Machine extension only lets Claude look at audiences I've already built, never make one. Is that the case?**

Not quite. The La Growth Machine extension for Claude lists a tool named `create_audience_from_linkedin_url`, so its audience tools include a creation tool alongside the retrieval ones. The complete audience and lead group has five tools. On the audience side there are `get_audience`, `get_audience_leads` and `create_audience_from_linkedin_url`. For leads, the extension includes `get_lead_logs` and `get_lead_conversations`. La Growth Machine names both leads and audiences among the things the extension lets you manage directly from AI.